**Q: Built-in tools for Claude Managed Agents, Python. Exact type string and shape?**

The type is `agent_toolset_20260401`, and the whole toolset is one object in the `tools` list you pass to `client.beta.agents.create`:

```python
tools=[
    {
        "type": "agent_toolset_20260401",
        "default_config": {"enabled": True, "permission_policy": {"type": "auto"}},
        "configs": [
            {"name": "web_fetch", "enabled": False},
            {"name": "web_search", "enabled": False},
        ],
    },
]
```

Three keys make it up. `type` identifies the built-in toolset. `default_config` is an object holding the toolset's defaults, which here enable the tools and set the `auto` permission policy. `configs` is a list with one entry per tool, each identified by `name`, and here it switches off both web tools. Note that under `auto` a call can pause for your approval, so your event-streaming loop has to answer it.